Kofi, a freelance bookkeeper on a paid Claude plan, keeps one enormous chat open for a client's quarterly reconciliation. Checking Current session in Settings > Usage, he sees his five-hour allowance draining quickly, although he is sending short questions. The length of the chat is a factor. With code execution enabled, Claude uses automatic context management: it summarizes earlier messages when a conversation nears the context window limit, the amount of information it can work with in one chat. That lets the conversation continue, but longer conversations that trigger it consume more of the usage limit, which is the budget for how much a person can use Claude over a period of time. When Kofi is approaching his usage limit inside a long chat, the recommended move is to start a new conversation.